**Q: Doesn't Claude Code check for changes to my claude.ai skills every 10 minutes? I'm trying to work out how often it syncs when I'm away from the keyboard.**

Ten minutes was the earlier interval. Claude Code 2.1.293, released October 7, 2026, changed claude.ai skill syncing to check for changes about every 40 minutes, instead of every 10, while no session is in use. The condition matters: the longer interval was introduced for the time when you have no Claude Code session in use, which is the situation you're describing. The 40-minute figure is also approximate rather than an exact timer. To see whether your installation has the change, run `claude --version` and look for 2.1.293 or later.